In a cooking-class app for Windows, students complain that the edges of the chef's picture are cut off, hiding the ingredients. The developer, Luis, needs the whole picture visible even if the window has a different shape.

This is controlled by the aspect argument of `subscribeWithView(hwnd, aspect, resolution)` in the Canvas API, the Zoom Video SDK for Windows feature that renders video straight into a window. The Zoom plugin's video-sdk/windows skill lists four options. `ZoomVideoSDKVideoAspect_Original` letterboxes or pillarboxes with no cropping. `ZoomVideoSDKVideoAspect_FullFilled` fills the window and may crop edges. `ZoomVideoSDKVideoAspect_PanAndScan` uses a smart crop to fill the window. `ZoomVideoSDKVideoAspect_LetterBox` shows the full video with black bars.

Luis should pick `ZoomVideoSDKVideoAspect_Original` or `ZoomVideoSDKVideoAspect_LetterBox`, since the other two can crop.